A bakery owner is opening a second shop and wants to tell his customers, but he has only a few notes and no finished text. He also wants to look the message over before it is stored in his GoHighLevel account. The write-email-campaign skill, one of seven in the Email Marketing for GoHighLevel plugin in the Claude marketplace, fits this job. It writes a newsletter, announcement or offer email, and his news counts as an announcement. The skill produces subject lines, preview text and the body, then shows the email as it looks in the inbox. After his approval, it saves the email as a draft campaign in GoHighLevel. Scheduling or sending is the job of a different skill in the same plugin, schedule-email-campaign.